Lena sets a phone alarm whenever Claude Code hits a usage limit, then walks back to her desk at the reset time to type "continue" so her test migration picks up again. Claude Code can handle that step itself.

In an interactive session signed in with a claude.ai subscription, Claude Code can wait in the open session after a usage limit is reached and continue the interrupted task shortly after the reset. Both conditions matter: the session must be interactive, and the sign-in must be a claude.ai subscription. The wait happens in the open session, so Lena leaves it running. If she prefers to restart work by hand, automatic continue can be turned off.

Claude Code didn't offer this wait before v2.1.234, so Lena needs that version or a later one to retire her alarm.